The pattern tables and keep list that come with `/claude-api prompt-audit` serve as the reference for finding Claude API prompt instructions that are dated, repeated or in conflict with each other. They work as a read-only aid. When `/claude-api latency-optimize` applies them to a prompt whose text is the thing to change, it asks the user nothing, runs none of the audit's billed checks, and produces neither the audit's full report nor its diff. The findings are folded briefly into the latency answer.